Overnight, an online thrift store sends thousands of product descriptions through Claude's Message Batches API. The developer cares only about the ceiling for that bulk work. Her script downloads every limit the organization has, and she is puzzled that the rows don't map one to one onto model names.

In the Rate Limits API, part of the Admin API, each entry in the response represents one rate limit group. Model limits are grouped, so several model versions share a single set of limits. The remaining groups cover the Message Batches API and the web search tool. To receive one kind only, pass the `group_type` query parameter, which restricts the list to one group type. Model entries have the type `model_group` and the Message Batches entry has the type `batch`, so her request becomes:

```
/v1/organizations/rate_limits?group_type=batch
```